Deepak has three unrelated fixes for a mobile backend: a slow query, a broken date parser, and an outdated dependency. He doesn't want the details of one crowding out the others, and he wants each change kept apart for review.

In a Claude Code project (public beta on Pro, Max, Ultra, Team, and Enterprise plans), threads do this work. The project conversation coordinates, and threads are the workers it starts. Every thread is a separate session with its own context window, handles one piece of work, and reports back to the project conversation once it finishes.

Deepak pastes the three tasks into the conversation. A thread that runs as a cloud session, called a cloud thread, works on its own branch. It opens a pull request when the work calls for one, so not every thread ends in a pull request.